**`sample document` in ASM output**

The `sample document` is the nested Allotrope Simple Model (ASM) document that records what was measured. The Field Classification Guide of the instrument-data-to-allotrope skill (bio-research plugin, anthropics/knowledge-work-plugins) assigns to it every field about the sample being measured. Sample ID, name and batch go in directly. Well position is stored as its `location identifier`, and a plate barcode as its `well plate identifier`. Source and destination locations also go there, with prefixes.

```json
"sample document": {
  "sample identifier": "Sample_A",
  "location identifier": "A1",
  "well plate identifier": "96WP001"
}
```